Priya is writing a logging script that Claude Code will call at several points in a session. To label each log entry she needs to know which session triggered it, which folder was active, and which moment fired the script.

That information arrives on its own. According to the hook-development skill in Anthropic's plugin-dev toolkit, all Claude Code hooks receive JSON via stdin, and these fields are common to every event:

```json
{
  "session_id": "abc123",
  "transcript_path": "/path/to/transcript.txt",
  "cwd": "/current/working/dir",
  "permission_mode": "ask|allow",
  "hook_event_name": "PreToolUse"
}
```

`session_id` identifies the session, `transcript_path` points to the transcript, `cwd` gives the current working directory, `permission_mode` is either "ask" or "allow", and `hook_event_name` names the event. In bash, Priya can read stdin with `input=$(cat)` and pull out fields with `jq -r`, the approach the skill's validation scripts take.